**Q: I figured `entryId` is the identifier for every channel in the Zoom Contact Center Android SDK, scheduled callbacks included. Correct?**

No, `entryId` covers only some of them. In the Zoom Contact Center SDK for Android, a `ZoomCCItem` defines the channel and its identifiers, and the identifier depends on what is being set up:

- `entryId` is used for chat, video and ZVA.
- `apiKey` is used for scheduled callback and for campaign mode.

A scheduled callback integration therefore takes `apiKey`, while a chat or video integration takes `entryId`. The `contact-center/android` skill of the partner-built Zoom plugin in Anthropic's anthropics/knowledge-work-plugins repository states these rules, along with the use of `ZoomCCItem`, as hard guardrails.